The "Troubleshoot a Problem" workflow in the scientific-problem-selection skill (bio-research plugin, Anthropic's anthropics/knowledge-work-plugins repository) lists four numbered modules, called skills. Skill 5, Decision Tree Navigation, plans decision points and moves between execution and strategic thinking. Skill 4, Parameter Strategy, fixes one parameter at a time and lets the others float. Skill 6, Adversity Response, frames problems as opportunities for growth. Skill 7, Problem Inversion, offers strategies for navigating around obstacles.